**Questions admins ask about the limits of Enterprise Admin Console control over Claude Code**

*Does a sign-in bind a developer to our settings permanently?*
No. Console settings for Claude Code in the terminal and in VS Code hold only while the developer is signed in, and a sign-in lasts up to about a month. A developer can also sign in to a different organization or never sign in. A managed settings file on the computer can require the sign-in because it applies to every session, but it also stops Claude Desktop from working on that computer.

*If we turn off **Allow sign-in from Claude Code in terminals and IDEs**, does access end at once?*
Only for new sessions. Claude Code won't start for signed-in developers, and it tells them why. An open session can keep its settings and keep using your connection, meaning your provider or gateway, until the developer exits it. Removing the developer's access to that provider or gateway stops its model requests sooner.

*Our gateway's sign-in flow is `broker`. Is that one switch enough?*
No. For a gateway or an Amazon Bedrock proxy with the `broker` flow, take the last step of "Allow browser sign-in where your gateway uses the Entra broker" instead. It turns on both switches, either for one group or for the whole organization.

*Can the console push our plugins and MCP servers to terminals?*
It can't install them there. If you need them installed for developers, keep managed settings on the computer beside the console.

*Would keeping managed settings let us control added directories or `claudeMdExcludes`?*
No. Those two follow the developer's own settings whether or not managed settings remain on the computer.